# Incident review: sandboxes stopped starting after a move to `gateway`

**System:** self-hosted Claude Managed Agents on a GKE cluster. Each session gets a sandbox pod, and `egress.mode` in `cma-values.yaml` sets what that pod can reach.

**Symptom.** The team narrowed `egress.mode` from `publicInternet` to `gateway`, and new sandboxes failed to come up. The `worker` container logged `refusing to start: this pod can still reach`, followed by `169.254.20.10`.

**Why the old mode hid it.** A sandbox tries addresses that should be blocked and refuses to start if one connects. The cluster's API Service and cloud metadata services are tested in all three modes. Internet and DNS addresses join the list only in `closed` and `gateway`, so `publicInternet` had never probed them. Cluster DNS, meaning the servers in the pod's `/etc/resolv.conf` on TCP port 53, is tested in `closed` alone.

**First cause.** The logged address belongs to NodeLocal DNSCache, a DNS server on the node, tested on TCP port 53. The team turned it off and updated the `gke.dns` value in `cma-values.yaml` to match. This cache can also answer at the cluster DNS address. The AKS counterpart is LocalDNS, at `169.254.10.10` and `169.254.10.11`, and it must be turned off too.

**Second cause.** The same log line then named `2606:4700:4700::1111`. This is the IPv6 half of the internet check, which also tries `1.1.1.1`, each on TCP ports 53, 80, and 443. Policies were being enforced for IPv4 but not for IPv6. The network plugin has to enforce them for the IP version of every tested address, and sandboxes started once it did.

**For next time.** That log message has three common causes: policies that aren't enforced, a rule of your own that opens the address, and an address that is a node's DNS server. This incident involved the first and the third.